`workflow_run.created` confirms that a dynamic workflow run exists in a Claude Managed Agents (beta) session, but it makes no claim that execution has begun. The run's state comes from the status event that follows. Execution is confirmed by `workflow_run.status_running`, which can arrive a while after creation. A run that is idle from the start might instead get `workflow_run.status_idle` ahead of any running event, so a client should not hard-code "created, then running" as the only opening sequence.